Why would an agent misjudge where a button is when the screenshot looked perfectly sharp on Kwame's monitor? He maintains a test harness for a logistics company and wants to understand the mechanism. Anthropic's May 2026 computer use guide, covering the Claude 4.6 family and Opus 4.7, explains it this way. When a screenshot goes to Claude's Computer Use API, the model returns click coordinates in the coordinate space set by `display_width_px` and `display_height_px`. The API also has internal processing limits on image size, and an image that exceeds them is downscaled before the model sees it. The model then clicks based on a degraded version of the image, while Kwame's harness, the code that executes the clicks, expects coordinates aligned to the original resolution. Downscaling the screenshots himself to fit within the limits removes that mismatch.